One kind of event becomes unreadable, but isn't lost, when an organization switches off Anthropic's Compliance API. Recording of these events continues through the off period, and they're returned by the Activity Feed as soon as the API is enabled again. They are Access Transparency events, and the behavior applies to organizations enrolled in Access Transparency. For such an organization, disabling the API delays access to these events without leaving a gap in them.